Is the wider economy helping or hurting homebuilders right now? A pension fund trustee raises that question while reviewing a proposed stock purchase, and company figures alone cannot settle it. The macro context step of the `/research-equity` command is aimed at this kind of question. The command ships in the partner-built LSEG Financial Analytics Plugin in Anthropic's financial-services GitHub repository.

It calls `qa_macroeconomic` for three indicators in the company's primary market: GDP (gross domestic product), CPI (the consumer price index, a gauge of inflation) and the policy rate set by the central bank. The command then summarizes whether the economic environment is a tailwind or a headwind for the sector, meaning a help or a drag. That summary becomes the macro backdrop in the finished research note, where the trustee can read it next to the company's estimates and financials.